Every time a new ward of volunteers gets a Slack channel, the lone developer at a city food bank clicks through admin screens to set up Claude for it. She would rather run a script, and before writing one she needs to know whether her organization can.

The Claude Tag API is the programmatic way to set up Slack channels for Claude and change their settings. Two conditions come first. It is available to Claude Enterprise organizations only, so a food bank on any other plan can't use it. It is also in beta, and its beta header is:

```
experimental-claude-tag-2026-10-21
```

If her organization is on Claude Enterprise, her script uses that header value and calls operations such as Set Up Slack Channel and Update Slack Channel.